**Q: Where do settings go when I call `query()` in the Claude Agent SDK for Python? I want to give it a system prompt and limit the turns.**

They go in a `ClaudeAgentOptions` object. Build it with the settings you want as keyword arguments, then pass it to `query()` through the `options` parameter alongside your `prompt`:

```python
import anyio
from claude_agent_sdk import query, ClaudeAgentOptions

options = ClaudeAgentOptions(
    system_prompt="You are a helpful assistant",
    max_turns=1
)

async def main():
    async for message in query(prompt="Tell me a joke", options=options):
        print(message)

anyio.run(main)
```

In this example `system_prompt` carries your instructions and `max_turns` is set to 1. The same class holds the SDK's other settings as well, such as `cwd` for the working directory and `allowed_tools` for tools that should be auto-approved.